**Retrying a Claude Sonnet 5.5 request that uses `between_tools` thinking**

*Our Claude Sonnet 5.5 calls send `thinking: {"type": "between_tools"}`. What should my own retry on Claude Sonnet 5 do with that, and does the credit token still work?*

That thinking type is accepted by Claude Sonnet 5.5 alone, so it can't carry over. You have two options: omit `thinking` from the retry, or set a type that the fallback model accepts. They differ for the credit token, which redeems fallback credit. The token survives only if you omit `thinking`, and even then only when the refused request sent the `server-side-fallback-2026-07-01` beta. Switching to another thinking type doesn't preserve the token.